"Escape Hatches" is one of the prompt-writing practices in the README of the Ralph Loop plugin for Claude Code. It advises always using `--max-iterations` as a safety net that prevents infinite loops on impossible tasks, and also stating in the prompt what to do if stuck:

```bash
# Recommended: Always set a reasonable iteration limit
/ralph-loop "Try to implement feature X" --max-iterations 20

# In your prompt, include what to do if stuck:
# "After 15 iterations, if not complete:
#  - Document what's blocking progress
#  - List what was attempted
#  - Suggest alternative approaches"
```

The numbers 20 and 15 are the README's example values.